# Forum answer: "My browser driver takes one command per request"

**Question.** I use the browser use tool (`browser_toolset_20260801`) with `claude-haiku-5-5` on the Messages API. My executor can run only one call per round trip, yet responses arrive like this:

```json
[
  {"type": "tool_use", "id": "toolu_01D7FLrfh4GYq7yT1ULFeyMV", "name": "left_click",
   "toolset_name": "browser", "input": {"target": {"type": "ref", "ref": "ref_3"}}},
  {"type": "tool_use", "id": "toolu_01Ez4kLb1nQ2vXo8sJ9pWm3c", "name": "type",
   "toolset_name": "browser", "input": {"text": "install"}},
  {"type": "tool_use", "id": "toolu_01FkP8rTz6uYh2mNq4LsXw7v", "name": "key",
   "toolset_name": "browser", "input": {"text": "Enter"}}
]
```

Can I run the first and ignore the others?

**Answer.** No. That turn is a batch action, and browser use keeps the computer use tool's rule that every `tool_use` gets a `tool_result` in the next `user` message. You have two proper options.

*Turn batching off.* Set `disable_parallel_tool_use` to `true` in `tool_choice`. `claude-haiku-5-5` then returns at most one member call per turn, which fits your executor. The price is additional round trips for the same task.

*Support the batch.* If you can extend the executor, run click, type and key in sequence and send three results in one `user` message. Each includes `toolset_name` and a short line such as `Clicked element ref_3.` Since Enter opens a results page, the `key` result adds a `browser_state` block with the tab's updated URL.

If you borrow handler code written for computer use, most of the batch contract transfers, but two things do not. The halt text for skipped calls is `Not executed: an earlier action in this turn failed.` in browser use, and the `content` of a successful result follows the browser member rules. For where cache breakpoints within a batch take effect, see the `cache_control` entry among the computer use tool's parameters.